**Test plan: a fixed search result for checking citation handling with the Claude Python SDK**

Code that consumes citations is easier to test when the cited content never changes. The Claude Messages API lets you write a `search_result` block, which carries citable text with a `source` and `title`, directly into a user message, and that placement is well suited to testing and development. The test below sends one hard-coded result to `claude-opus-5-6`.

```python
from anthropic import Anthropic
from anthropic.types import TextBlockParam, SearchResultBlockParam

POLICY = "Library books may be renewed twice, for two weeks each time."

def test_single_block_citation():
    response = Anthropic().messages.create(
        model="claude-opus-5-6",
        max_tokens=1024,
        messages=[{
            "role": "user",
            "content": [
                SearchResultBlockParam(
                    type="search_result",
                    source="kb://renewals",
                    title="Renewal Policy",
                    content=[TextBlockParam(type="text", text=POLICY)],
                    citations={"enabled": True},
                ),
                TextBlockParam(type="text", text="How often can I renew a book?"),
            ],
        }],
    )
    for block in response.content:
        if block.type == "text":
            for c in block.citations or []:
                assert c.start_block_index == 0
                assert c.end_block_index == 1
                assert c.cited_text == POLICY
```

The request uses two types from `anthropic.types`. More `SearchResultBlockParam` entries could sit ahead of the question in the same message, still within a single call.

The first two assertions follow from the half-open range. `start_block_index` is the 0-based position of the first cited block, and `end_block_index` is exclusive and always exceeds it. A `content` array with one element allows only the range from 0 to 1.

The third assertion follows from the definition of `cited_text`: it is a string with the full text of `content[start_block_index:end_block_index]` joined together. For a one-block result, that is the block itself. The field is not counted toward output tokens.

Leaving out `citations={"enabled": True}` would make the loop check nothing, because citations are disabled by default.